`*.example.com` is the wildcard form of an `allowed_hosts` entry in Claude Managed Agents, where `allowed_hosts` is the list of permitted hosts under `limited` (deny-by-default) networking. It matches every subdomain of `example.com`, including `www.example.com`, and does not match `example.com` itself. The bare form, `example.com`, is the reverse: it matches that exact host and nothing else, so `www.example.com` is left out. Neither form contains the other.